**I figured MCP's `skills/list` gives a short summary and I have to call `skills/get` on each skill for the details. Is that right?**

That extra call isn't needed. In the Model Context Protocol (MCP) Skills extension, each entry returned by `skills/list` is complete, so clients do not need `skills/get` for additional metadata. Every entry has three fields:

- `uri` is the resource URI of the skill's `SKILL.md`, such as `skill://code-review/SKILL.md`.
- `frontmatter` holds all YAML frontmatter fields, unchanged, including `name` and `description`.
- `resources` is the complete file manifest, or the string `"dynamic"` for generated content.

Write your client to handle both forms of `resources`. The file contents themselves are retrieved separately with `resources/read`.